**Entry shapes in `plugin_errors` and `plugin_warnings`**

`plugin_errors`, in a marketplace validation report from the Claude Enterprise Plugins API, has one `{name, error, error_code}` object per plugin that a synchronization would skip. `plugin_warnings` has one `{name, warnings: [{message, error_code}]}` object per plugin with warnings. Only the first list influences `valid`, which is `true` when `marketplace.json` is well-formed and there are no plugin errors. A sample error entry:

```json
{
  "name": "deploy-helper",
  "error": "The plugin has a top-level bin/ directory.",
  "error_code": "marketplace_sync_bin_directory_not_allowed"
}
```